Claude Code 2.1.20 changed how Anthropic's agentic coding tool handles permissions and backups. Background agents began prompting for tool permissions before launching. Permission rules like `Bash(*)` became accepted and are treated as equivalent to `Bash`. Config backups became timestamped and rotated, with the 5 most recent kept, to prevent data loss.